**Q: I assume that to add a picture to a LinkedIn draft, I have to leave Claude and upload it on Taplio's site first. Correct?**

No. Taplio says that with its plugin for Claude, media stays in the chat. Claude opens a panel showing the media library you have already built, so you can choose something you have used or stored before. For a new file, Claude opens a drop zone instead. In both cases the media lands straight on the draft. Taplio's listing on the Claude marketplace says Claude can attach your images or your video, which fits its broader claim of no tab switching and no copy and paste.